A session's toolset configuration in Claude Managed Agents (beta) is taken at creation and kept while the session runs. That configuration includes permission policies, the rules for which tool calls can run. You can change policies by updating the agent, but the update applies only to sessions created afterward; running sessions keep what they were created with. To change the policies of a session that already exists, update that session's tools.